Three kinds of compute sit behind a subtitle-translation service: uploads trigger a Lambda function, long films go to EC2 instances, and a review tool runs on EKS. The developer expects to write three different sign-in routines for the Claude API.

One is enough. With Workload Identity Federation, a workload exchanges an AWS-signed OIDC token for access to the Claude API, and the AWS STS `GetWebIdentityToken` API supplies that token. The call uses the workload's ambient AWS credentials, so the same integration covers Lambda, EC2, ECS, and EKS. The token asserts the caller's IAM identity.

This Python function with `boto3` can be shared by all three components:

```python
import boto3

def get_sts_web_identity_token() -> str:
    sts = boto3.client("sts", region_name="us-east-1")
    resp = sts.get_web_identity_token(
        Audience=["https://api.anthropic.com"],
        SigningAlgorithm="RS256",
        DurationSeconds=300,
    )
    return resp["WebIdentityToken"]
```

The client is pinned to a region because `GetWebIdentityToken` is available only on regional STS endpoints.